# Questions About Tenants and Boundaries in Claude Desktop on 3P

Claude Desktop on third-party (3P) is the deployment mode in which an organization chooses the provider that runs model inference.

**Does inference run in my own cloud tenant?**
On Google Cloud's Agent Platform and Amazon Bedrock, it does. Public sector and highly regulated organizations using either provider operate within the compliance boundary that the provider and region supply.

**Is the same true for Microsoft Foundry's Hosted on Azure option?**
No. Hosted on Azure runs inference in a service that Anthropic operates on Azure infrastructure, outside your Azure tenant. The other Foundry option, Hosted on Anthropic, sends prompts and completions to Anthropic's own infrastructure.

**With Hosted on Azure, does everything stay on Azure?**
Prompts and completions are processed on Azure infrastructure, and retained content is stored there, including content that Anthropic's safety systems flag for Anthropic to review. Operational data is stored on Anthropic's systems outside Azure. It contains no prompts or completions, and examples are safety classifier scores, identifiers, and usage and billing data.

**Does operating my own LLM gateway settle how data is handled?**
It doesn't. Handling depends on the upstream provider to which the gateway routes each request.

**What applies when the provider is the Anthropic API?**
Anthropic processes conversation data under your organization's Anthropic agreement.

**On Amazon Bedrock or the Agent Platform, can the desktop app's connections to Anthropic be removed entirely?**
The app connects to Anthropic-operated hosts, and those connections can be turned off. Even with all of them off, some connections can remain for three purposes: downloads by the standard installer, the Enterprise Admin Console, and optional features. Beyond those, your inference provider determines the deployment's compliance posture.